**Tidying folders in the middle of a project**

Noor, an event planner on a Mac, renames her folders as plans firm up: "Venue ideas" becomes "Venue final" and moves into the client's directory. Claude was working with that folder in a cloud session in Cowork, so she had been postponing the tidy-up to avoid connecting the folder all over again.

She no longer has to wait. Claude Desktop v6.6395.0 (2026-11-17) added a Cowork prompt on macOS for this case. When a folder connected to a cloud session is renamed or moved, the prompt offers to keep it connected, so it doesn't have to be connected again.

Noor renames or moves the folder and accepts the prompt to keep the connection. The release added the prompt on macOS, and it concerns folders connected to cloud sessions.